Changing `display` away from `"titles"` does not clear a 400 error for a HIPAA-enabled organization if the Claude Messages API request still lists `thinking-display-titles-2026-12-01` among its betas. The error applies to every request from such an organization that carries that header. The feature behind it is thinking titles, a beta that streams brief lines about what Claude is working on during reasoning, and it is not eligible for HIPAA. The fix has two parts: remove the header and choose another display value.